Monitoring a Claude apps gateway replica, for example in a Kubernetes Deployment, takes a liveness probe and a readiness probe. The readiness check tests whether the gateway's store can be reached. If the operator has configured a readiness grace period, a store that goes silent doesn't fail the check at once, and the replica can be reported ready until that period runs out. Readiness is served at `GET /readyz`, while the liveness probe should point at `GET /healthz`.